A marina's berth-booking agent runs on Claude Sonnet 5.5 on Amazon Bedrock, where it operates the harbour office's desktop software. It reasons only between tool calls, has never been told how hard to work, and names another Sonnet model as its backup. The owner wants Claude Opus 5.6.

Four changes follow from that setup:

- Remove the `between_tools` thinking type.
- Replace any Sonnet model named as an advisor or a fallback. The permitted fallback models for Claude Opus 5.6 are `claude-opus-5-5`, `claude-opus-5`, and `claude-opus-4-8`.
- Set the effort level explicitly. Start at `medium`, then compare quality, cost, and latency on real bookings.
- Swap the `computer_20251124` tool for the toolset, a step that applies on Amazon Bedrock.

If the marina were starting from Claude Sonnet 5.6, it would likewise have to replace any Sonnet model named as an advisor or fallback.